Adding `strict: true` to a tool definition turns on strict tool use, the Claude Platform feature that makes Claude's tool inputs follow the tool's JSON Schema. Every model supports it through the Messages API at `/v1/messages`. The feature is also eligible for HIPAA readiness, on one condition: protected health information (PHI) stays out of the JSON schema definitions. In the Python SDK, the flag sits beside the tool's name and schema:

```python
tools=[
    {
        "name": "search_hotels",
        "strict": True,
        "input_schema": {
            "type": "object",
            "properties": {"city": {"type": "string"}},
            "required": ["city"],
            "additionalProperties": False,
        },
    }
]
```